The finance director of a wholesale distributor is asked to release an engineer from normal duties for AI training. She wants to know what the training is meant to produce for the business before she agrees.

The training in question is Anthropic's Frontier Deployed Engineer Residency, part of Claude Frontier Academy. Anthropic states its aim in one sentence: "The goal is agentic systems that change how a business runs, from faster, redesigned processes to new products and services." The range therefore runs from improving existing operations to creating new things to offer customers. The program's structure ties this goal to the nominating company, because after a 4-day intensive each resident spends 12 weeks leading a Claude deployment at their own organization, with cohort-based mentorship and support from Anthropic engineers.